# Which reply does an event need? A guide for apps hosting the commerce-agents shopping agent

An application that embeds the shopping agent from Anthropic's commerce-agents repository on the Managed Agents API (beta) handles three events from the session's stream. The event type decides the response.

**If the event is `agent.message`,** it holds assistant text. Render it as chat.

**If the event is `agent.custom_tool_use`,** the agent is calling one of seven presentation tools, the custom tools that your app executes: `present_products`, `present_comparison`, `present_plan`, `present_guide`, `present_order_status`, `checkout` or `present_suggestions`. Work through four steps:

1. Validate the payload against `shopping_agent/tools/presentation.py`.
2. Fill in titles, prices and order data by id from your own systems. The reference join is `shopping_agent/enrichment.py`.
3. Render the result.
4. Reply with a `user.custom_tool_result`.

No call may go unanswered. A session waits until it has the reply, even when the call was `present_suggestions`.

**If the event is `session.status_idle` with `stop_reason: requires_action`,** a write is waiting for confirmation. Show your UI, then reply with a `user.tool_confirmation`.

The third case follows from the manifest's permissions for tools on the storefront MCP (Model Context Protocol) server. Writes are set to `always_ask` and pause the session, whereas reads run with no confirmation step. The server enforces provenance and caps under whichever policy the manifest sets, and the toolset is deny-by-default, so a newly added server tool is unavailable until it is enabled in the manifest.